**Q: Biweekly and semimonthly are the same thing, right? I just tell Claude's payroll-prep skill "twice a month" and it's covered?**

No, they are different schedules, and the payroll-prep skill in Anthropic's Small Business plugin notes that the two get mixed up constantly. Biweekly pay comes every two weeks, which makes 26 runs a year. Semimonthly pay falls on the 15th and the last day of the month, which makes 24 runs. The phrase "twice a month" may not settle it. If an owner says "twice a month" and the last period ran the 1st through the 14th, the skill tells Claude to ask which schedule applies rather than assume one.